Any Claude model, the Messages API, a Hosted on Anthropic deployment, and no way to call the skill version download endpoint (`GET /v1/skills/{skill_id}/versions/{version}/content`): together these describe how one cloud platform supports Agent Skills, the feature that equips Claude with reusable instructions, scripts and templates. Deployments of another hosting type do not get the feature there. The platform in question is Microsoft Foundry.